# Worked example: an inventory of External Storage

An engineer wants a list of every External Storage entry with its name and user profile. She uses `anthropic_beta_external_storages`, a data source in the Anthropic Terraform provider (public beta).

```hcl
data "anthropic_beta_external_storages" "inventory" {
  max_items = 0
}

output "inventory" {
  value = [
    for s in data.anthropic_beta_external_storages.inventory.items : {
      id              = s.id
      display_name    = s.display_name
      user_profile_id = s.user_profile_id
    }
  ]
}
```

The argument `max_items` caps the number of items fetched. A value of 0 fetches all of them, the same as omitting the argument.

Her output picks three of each item's read-only attributes. The other five are `created_at`, `updated_at`, `provider_config`, `setup_template_version` and `status`. Two of her choices can be null: `display_name`, the human-friendly name, when none was set, and `user_profile_id`, which otherwise names the user profile that the storage is bound to.

She considers checking that every `id` begins with `estrg_`, the usual prefix for an External Storage ID. That check would fail in one case. Through Claude Platform on AWS, storage whose `provider_config.type` is `aws` is identified by its bucket ARN, `arn:<partition>:s3:::<bucket_name>`, where `<partition>` is the partition of the bucket's region.

To extend the inventory to Google Cloud buckets, she can read the `provider_config.gcp` block. Its `bucket_name` omits the `gs://` prefix, its `project_number` is the number of the Google Cloud project that holds the bucket, and its `region` is the bucket's Google Cloud region.